**Q: One of my items sold nothing for two weeks because the shelf was empty, and a shipment is on its way. Won't inventory-planner read those zeros as weak demand and tell me to buy less?**

Its rules prohibit that reading. The inventory-planner skill in Anthropic's small-business plugin says an out-of-stock period must not be treated as zero demand, because it is suppressed demand and biases everything downstream. The shipment falls under a separate rule: a reorder must never be sized without subtracting stock that is already inbound. So the units on their way are taken off the recommended quantity, and the empty weeks are not counted as evidence that customers stopped wanting the item.